`oidc_federation` is the `authentication.type` of a Workload Identity Federation profile, a named configuration file for the Claude SDK and `ant` CLI. Here it is in `configs/production.json`:

```json
{
  "version": "1.0",
  "authentication": {
    "type": "oidc_federation",
    "federation_rule_id": "fdrl_...",
    "service_account_id": "svac_...",
    "identity_token": {
      "source": "file",
      "path": "/var/run/secrets/anthropic.com/token"
    }
  },
  "organization_id": "00000000-0000-0000-0000-000000000000",
  "workspace_id": "wrkspc_...",
  "base_url": "https://api.anthropic.com"
}
```

The rule ID, service account ID, and `identity_token` nest inside `authentication`; the remaining fields are top-level. Omitting `authentication.identity_token` makes the SDK fall back to `ANTHROPIC_IDENTITY_TOKEN_FILE` or `ANTHROPIC_IDENTITY_TOKEN` from the environment.